Marisela coordinates events for a catering company. Her to-dos are spread across meeting invites, client emails and messages from the kitchen team, and each morning she spends time working out what to do first. She wants help that covers her task list and her daily plan, and that also retains what matters about her work.

Productivity, a plugin listed in the Claude marketplace, addresses those three needs. It manages tasks, plans the user's day, and builds up memory of important context about the user's work. Its listing says that it syncs with calendar, email and chat "to keep everything organized and on track," and those are the three places where Marisela's commitments arrive. She gets the plugin from its page at claude.com/marketplace/plugins/productivity, which has an "Add to Claude" link.